When the goal is a SQL query that is optimized and written according to best practices, the Data plugin for Claude has a dedicated command for it. Among the plugin's six slash commands, which also handle tasks such as dataset profiling, visualizations and dashboards, the one that its marketplace listing assigns to writing such SQL is `/write-query`.